An appliance repair service gives technicians a chat helper built on the Claude API. Each question goes out with the same thick service manual attached, and technicians standing in a customer's kitchen wait while it is processed again. To speed things up, the developer has been trimming chapters by hand.

Prompt caching removes the need for that workaround. It reuses portions of a prompt that were already processed, such as a large system prompt, a document or the conversation history, across API calls, which lowers both cost and latency.

Two charges are involved. A cache write is billed when the manual is first stored. A cache read, also called a hit, is billed when a later request retrieves it, at a fraction of the standard input price. Both are priced relative to the model's base input price, and the read multiplier differs by model.